**Q: Where does the $60 million figure in TAMKO's Claude story come from? Is it savings from the AI work on one line?**

It is capital TAMKO Building Products avoided spending. The company was running out of capacity at its polyester mat plant in Columbus, Kansas, and had planned to build another plant. After its work with AI and Claude, TAMKO reported cutting restarts on the Columbus line by 95%, down to about one for every 1.2 million square feet of mat. CEO David Humphreys said the line now runs at 95 percent uptime and faster than before. With that improvement, he said, TAMKO no longer needs the additional plant, which avoids about $60 million of capital.